**Maturity stages for Model Context Protocol extensions**

Extensions to the Model Context Protocol (MCP) were given a maturity lifecycle by SEP-3392, titled "Extension Lifecycle". A SEP is a numbered MCP proposal, and this one is of the Process type. Peter Alexander wrote and sponsored it, it was created on 2026-09-25 as PR #3392, and it reached Final status.

In the lifecycle it defines, every extension begins as Experimental. It may then advance to Beta. From there it either becomes Stable while remaining an extension, or is promoted into the core specification. The stage has practical consequences, because it settles three questions: which protocol changes are allowed, who approves those changes, and how much stability an implementer can expect.

The idea of staged maturity had come up earlier. SEP-2596 left "feature maturity tiers" as an open question and pointed to the alpha/beta/GA model used in Kubernetes. SEP-3392 supplied the answer, but for extensions specifically.

Two limits on its scope are worth remembering. First, SEP-3392 revises the extension lifecycle that SEP-2133 defined, and it leaves the way extensions are negotiated unchanged. An extension's stage governs how its specification evolves, and negotiation works as it did before. Second, a Final SEP is preserved as a historical record of the design as it was accepted. Protocol changes made after finalization do not appear in it. Anyone who needs the authoritative requirements should consult the current MCP specification and its changelog, and read SEP-3392 for the accepted design and the reasoning behind it.